# Platform comparison: Claude Mythos 5.2 on Amazon Bedrock and elsewhere

Organizations verified through Anthropic's verification programs, such as the Cyber Verification Program, can use Claude Mythos 5.2, the counterpart to Claude Fable 5.2. Before any model ID changes, confirm that your organization has access to Claude Mythos 5.2. After that, two parts of the Messages API migration from Claude Mythos 5.1 depend on where requests are sent.

| Topic on Claude Mythos 5.2 | Amazon Bedrock | Every other platform |
|---|---|---|
| `tools` entry of type `computer_20251124` | Works | 400 error |
| Failed prefix check | 400 error, a breaking change from Claude Mythos 5.1 | 400 error |

**Computer use.** Claude Mythos 5.2 supports it through the `computer_toolset_20260801` toolset, as Claude Fable 5.2 does. Outside Amazon Bedrock, replace the earlier tool with the toolset and rework the agent loop to match. On Amazon Bedrock the earlier tool may stay; with the InvokeModel API, put `computer-use-2025-11-24` in the request body's `anthropic_beta` array.

**Prefix check.** This check fails when code alters `system`, `tools`, or earlier messages between requests and then sends thinking blocks back. If your code makes such changes, run the prefix check test and point it at `claude-mythos-5-2`.

**Prices.** Claude Mythos 5.2 is cheaper than its predecessor, in USD per million tokens:

| Token type | Claude Mythos 5.1 | Claude Mythos 5.2 |
|---|---|---|
| Input | $10 | $8 |
| Output | $50 | $40 |
| Prompt cache read | $0.25 | $0.20 |

The cache read figures belong to these two models only, because that price differs from model to model.